**`linked_organization_spend_limit_reached` and the 402 refusal**

`linked_organization_spend_limit_reached` is the Claude API error to know for 402 refusals in Linked billing, the beta Claude Platform OAuth feature that charges requests to a customer's Claude organization. The API can refuse a request with a 402 when nothing on the billed organization's account can pay for it. Despite the error's name, the response doesn't reveal whether missing credit or a spend limit was the cause.